A handler that assembles Claude's reasoning from a Claude API stream meets two patterns. In one, `content_block_start` carries `{"type":"thinking","thinking":"","signature":""}`, `thinking_delta` events follow, and a single signature event precedes the close:

```sse
event: content_block_delta
data: {"type":"content_block_delta","index":0,"delta":{"type":"signature_delta","signature":"EqQBCgIYAhIM1gbcDa9GJwZA2b..."}}

event: content_block_stop
data: {"type":"content_block_stop","index":0}
```

That sequence is an ordinary thinking block. In the other pattern, the start event already contains the complete block, possibly followed by an estimated token count, and the block's type is `redacted_thinking`.